A setup link in Claude Tag lets someone else in the Claude organization submit a service's secret, so the admin doesn't have to collect it. When the link is sent from a Slack workspace's or channel's connect form for a custom connector, or for a credential that replaces an existing one, that place does not switch to the new credential on its own. Once the link has been used, the admin opens the connector's page and picks the new credential for the place under **Assign access**.